**Seeing every sandbox pod and where it lives**

An aquarium-supply retailer shares one Kubernetes cluster between its storefront and a product-description agent on self-hosted Claude Managed Agents. Hunting for a pod that is slow to exit, the developer wades through an unfiltered list of workloads.

A label narrows it to sandbox pods and shows each one's node:

```bash
kubectl -n cma get pods -l anthropic.com/role=sandbox -o wide
```

The command is used twice when stopping a `Terminating` pod. The first run shows which pods are `Terminating`, a state in which their code can keep running. The second run comes after she ends the processes in her session's pods, to check that the pod no longer shows `Terminating`.

A new pod can have the same name as the old one. Seeing the name again doesn't mean the stop failed, so she reads the status rather than the name alone.